**Q: This is my first time trying Anthropic's clinical-trial-protocol skill from the anthropics/healthcare repository. What should I expect to happen when I start it?**

A: The skill tells Claude to display a welcome menu and then stop and wait until you pick one of three numbered options. Option 1 is Research Only, which runs Steps 0-1 and sets `execution_mode = "research_only"`. Option 2 is Full Protocol, which runs Steps 0-5 and sets `execution_mode = "full_protocol"`. Option 3 is Exit, which ends the session with the message "No problem! Restart the skill anytime to continue." The menu describes Full Protocol as everything in Research Only plus generating all protocol sections and creating a professional protocol document. It closes with the prompt "Please select an option (1, 2, or 3):".